The prompt improver, a tool in the Anthropic Console that has Claude refine existing prompts, was tested by Anthropic on a multilabel classification task. Given 500 Wikipedia articles and titles, Claude 3 Haiku had to match article titles to a sentence pulled from an article at random. Anthropic reported on October 14, 2024 that Claude 3 Haiku's accuracy increased by 30% in comparison to the original prompt.